Google Cloud Marketplace is the billing channel for Claude Models on Google Cloud (Anthropic managed). Anthropic meters the usage and reports it to Google Cloud in Claude Consumption Units, each worth $0.01 USD. At that rate, 100 units come to $1. The resulting charges show up on the customer's Google Cloud bill, and no separate invoice arrives from Anthropic.